**Silent Callbacks and Unstable Raw Data in Zoom Meeting SDK Electron Apps**

The partner-built Zoom plugin in the anthropics/knowledge-work-plugins repository, a Claude plugin for building and debugging Zoom integrations, includes a "Common Issues" troubleshooting page for the Zoom Meeting SDK on Electron. It names four kinds of trouble. Two of them, native addon load failures and joins that fail after the SDK initializes, concern loading the SDK and entering a meeting. The other two, callback silence or partial feature behavior and raw data instability, are the subject of this passage.

A callback is a function the app registers so that the SDK can report back to it. When callbacks stay silent, or a feature works only in part, the plugin's guide points first to ordering: controller callbacks should be registered before the app invokes actions. Its second point concerns singletons, objects meant to exist as a single instance. An Electron app can run several processes, and the guide advises against initializing a singleton more than once across multiple processes. Its third point is to confirm that the feature is available for the account type and the meeting type in question.

Raw data instability gets a different set of remedies. The guide recommends bounded queues, meaning queues with a fixed maximum size, together with worker separation. If the renderer process or the main process saturates, it advises reducing frame sampling rates. Finally, it asks developers to ensure graceful unsubscription when the app leaves a meeting or performs cleanup.